"What am I supposed to put between the curly braces?" asks Hana, a platform engineer reviewing a colleague's change that adds Anthropic's coding CLI to a shared container configuration. Nothing needs to go there. The change uses the `claude-code` Dev Container Feature from the GitHub repository anthropics/devcontainer-features, a component listed in `devcontainer.json` that installs the Claude Code CLI globally. The feature's README has an options table with the columns Options Id, Description, Type and Default Value, and that table contains no rows. With no options listed, there is no documented setting to pass, and each example in the README adds the feature with an empty object `{}`:

```json
"features": {
    "ghcr.io/anthropics/devcontainer-features/claude-code:1": {}
}
```

The colleague's empty braces match the documented usage.